Firefox uses a different WebRTC implementation, and the troubleshooting guide for the Zoom Meeting SDK Web in the partner-built Zoom plugin (anthropics/knowledge-work-plugins) names that difference as the cause of video issues on Firefox. Its recommended approach has two steps: test the integration in Chrome first, and then adapt it for Firefox.